At a craft brewery, the developer of a recipe-scaling helper copies its setup into files named `helper_old.json` and `helper_older.json` before every change, just to have a record of what came before.

Claude Managed Agents already holds that record. An agent is the stored object that carries a model, a system prompt and tools, and an update that changes it creates a new version. In the Anthropic Go SDK, where these calls sit under `client.Beta`, the history is reached through the `Versions` sub-resource of `Agents`:

```go
iter := client.Beta.Agents.Versions.ListAutoPaging(ctx, agent.ID, anthropic.BetaAgentVersionListParams{})
```

After the context, the call takes the agent's ID and an empty `anthropic.BetaAgentVersionListParams{}`. It returns an auto-paging iterator that covers all versions of that agent. The brewery's code walks it with `iter.Next()` and `iter.Current()`, then checks `iter.Err()` once the loop is done.